**My MCP App can't reach my own API inside Claude**

*I figured an MCP App could call any URL, like a normal web page does. Mine gets blocked on every outside request when it runs in Claude. What am I missing?*

That assumption doesn't hold. In Claude, an MCP App (an interactive interface rendered in the conversation) runs under a content security policy that blocks all external origins by default. Nothing external is reachable until you declare it.

The declaration is made per resource: each `ui://` resource lists the origins it needs in `_meta.ui.csp`. Placement matters too. Put `_meta.ui.csp` on the content item that your `resources/read` handler returns, alongside the rest of that resource's `_meta.ui`. If your server has several `ui://` resources, declare the needed origins for each one.